A last-minute dinner and a special night out are the two occasions that one Claude marketplace listing mentions when explaining how its plugin gets people a table. The process it lays out begins with the person sharing what they want. After that, the listing says, they can "instantly browse top restaurants, check real-time availability, and secure a table in seconds." The plugin described this way is Resy, and the claims about speed and live availability are those of its marketplace page.